# Worked Example: Background Sessions with `claude agents`

A developer uses Claude Code 2.1.157 on Bedrock and wants a test suite and an agent session running in the background. `claude agents` is the agents view, where sessions are dispatched.

**Opening the view.** The developer presses `←←`. Version 2.1.154 made this shortcut work on Bedrock, Vertex and Foundry, and with telemetry disabled. That release also took streaming tool execution out from behind a feature flag, so it is always enabled in those same setups.

**Running a shell command.** In the view, the developer types:

```
! npm test
```

The pattern `! <command>`, added in 2.1.154, runs a shell command as a background session that the user can attach to and detach from. The equivalent from a shell prompt has the form `claude --bg --exec '<command>'`:

```bash
claude --bg --exec 'npm test'
```

**Dispatching an agent.** The developer's `settings.json` has an `agent` field. As of 2.1.157, `claude agents` honors that field for dispatched sessions. To use a different agent, the developer passes `--agent <name>`, which overrides the setting.

**Moving between worktrees.** A git worktree is a separate working directory for a repository, and Claude can manage worktrees for its sessions. In 2.1.157, `EnterWorktree` gained the ability to switch between Claude-managed worktrees mid-session.

**Cleaning up.** When the agent finishes, 2.1.157 leaves its Claude-managed worktree unlocked. The developer can therefore clear it with ordinary git commands, `git worktree remove` or `git worktree prune`.